`error.type` is the field to check when handling an error event, which is an error that the Claude API sends inside a stream after it has started. The HTTP status on such an error is either the stream's 200 or missing. For that reason, a branch for one status or for one error code's class doesn't catch it. Comparing `error.type` with a value such as `overloaded_error` identifies the error; the latest Python SDK exposes the field as `e.type` on `anthropic.APIStatusError`.